**Questions a team might ask before adding the Jitter connector to Claude**

*Who is Jitter for?*
Jitter's listing in the Claude marketplace names creative, brand and marketing teams. It calls Jitter a motion design platform that these teams use for work produced at scale.

*What kinds of content does it cover?*
The listing names five: social content, ad campaigns, product videos, animated graphics and UI animations. A team whose work falls into one of these categories matches the use Jitter describes.

*What does the connector add?*
It brings Claude into the user's Jitter files. The stated aim is to turn ideas and context into on-brand motion videos. In practice the user writes a prompt, gets a real animation that can be edited, polishes it in Jitter's timeline and exports it.

*Are there tools for uploading media?*
The connector's tool list contains two names that refer to uploads: `create_media_upload` and `complete_media_upload`.

*What about export?*
One tool, `get_export_url`, refers to export by name. The listing also describes export as a step the user takes after polishing the animation in Jitter.

*Does it reach team libraries?*
Two tools carry that term in their names, `listTeamLibraryTokens` and `manageTeamLibrary`. The listing gives the names of these media, export and library tools without explaining their inputs or outputs.